An allow-list was taking shape in Mei's editor: one line for every ability that her choir-rota assistant should keep. She only wanted two abilities gone, yet she was writing about all the others.

Claude Managed Agents (beta, `managed-agents-2026-04-01`) lets her state the rule once and list the exceptions. In the `agent_toolset_20260401` entry, which is the built-in toolset inside an agent's `tools`, putting `"enabled": true` in `default_config` switches the toolset's tools on by default. The `configs` array then names only what should be off:

```json
{
  "type": "agent_toolset_20260401",
  "default_config": { "enabled": true, "permission_policy": { "type": "auto" } },
  "configs": [
    { "name": "web_fetch", "enabled": false },
    { "name": "web_search", "enabled": false }
  ]
}
```

She sends this entry over raw HTTP to `POST /v1/agents`. With the `auto` policy shown here, a call can pause for her approval. When nobody is watching the run the answer is `deny`, and paused calls should never all get `allow`.